**Can someone show me the smallest useful tool for letting Claude know what time it is? I use Python.**

Here is the first tool built in the Claude with Amazon Bedrock course:

```python
from datetime import datetime, timedelta

def get_current_datetime(date_format="%Y-%m-%d %H:%M:%S"):
    return datetime.now().strftime(date_format)
```

It takes a date format parameter and returns the current timestamp. Small as it is, it follows the key principles for tool functions, which are plain Python functions executed when Claude needs additional information. The name `get_current_datetime` is descriptive. The parameter `date_format` is well named and has a sensible default, `"%Y-%m-%d %H:%M:%S"`. The function returns exactly what it promises.

Before Claude can use it, you also need to write a JSON Schema that describes the function and its argument.